The add command finished, but no login window appeared, and a technical writer is unsure whether Claude Code can actually reach her team's tasks yet.

With the Asana plugin for Claude Code, authentication does not happen at the moment the server is added. After the `asana` MCP server has been added, Claude Code opens the browser for Asana consent the next time that server is used. She approves the request there. To confirm the connection, she runs this inside Claude Code:

```
/mcp
```

The `asana` entry should be listed as **connected**. As a first test, she can ask Claude Code to "list my Asana workspaces" or "show my assigned tasks." This is the last of the plugin's three manual setup steps, after creating an Asana OAuth app and adding the V2 server.